A web agency looks after storefronts for several independent bookshops, each in its own repository. Its script builds a fresh agent definition per shop, repeating the model and tools, because the developer tried to put the repository address in there too.

Claude Managed Agents divides the settings between two calls. The agent holds the model, the MCP server declaration and the tools. The session holds the environment, the vault IDs and the mounted repository. In the Python SDK (beta):

```python
import os

agent = client.beta.agents.create(
    name="GitHub Agent",
    model="claude-opus-5-6",
    mcp_servers=[{"type": "url", "name": "github",
                  "url": "https://api.githubcopilot.com/mcp/"}],
    tools=[{"type": "mcp_toolset", "mcp_server_name": "github"}],
)

session = client.beta.sessions.create(
    agent=agent.id,
    environment_id=env_id,
    vault_ids=[vault_id],
    resources=[{
        "type": "github_repository",
        "url": "https://github.com/owner/repo",
        "authorization_token": os.environ["GITHUB_TOKEN"],
    }],
)
```

The shop's `url` belongs in the session's `resources`. Changing which repositories are mounted means creating a new session, because repositories are attached for a session's lifetime.